**Q: Which ID goes in the path when I list who asked for a connector? I assumed I'd need the ID of an individual request.**

The path takes the connector's ID. In `GET /v1/organizations/connector_requests/{directory_connector_id}/requesters`, the Claude API's List Connector Request Requesters endpoint, `directory_connector_id` identifies the connector's listing in the connector directory. You can recognize it by its `mcpd_` prefix.

If you have already fetched a Connector Request or a Connector Request Block, you have the value: it is the same ID that those objects carry as `directory_connector.id`. Copy it into the URL unchanged. Other prefixes belong elsewhere on this endpoint: `user_` IDs go in the `actor_ids[]` filter and `rsln_` IDs in `resolution_ids[]`. The endpoint is part of the beta Connectors API, for Claude Enterprise organizations only.